**Building a spend and activity readout for a session**

A dashboard showing tokens, web requests, cost and active time for a Claude Managed Agents session can draw all four from one place. Web search and web fetch request counts are under `server_tool_use`, time is in `active_seconds`, and cost at public list rates is in `list_cost`. Handle that cost carefully: of its two parts, `amount` and `currency`, the amount arrives as a string containing an integer number of cents, not dollars. The figures, token counts included, are running totals held in the session's `usage` object.